**What should the second request contain once my functions have run?**

*Coming from an API with a dedicated `tool` role.*

The Claude API uses only `user` and `assistant` messages for this. Keep the earlier messages, append the response's `content` unchanged as an `assistant` message, then add a `user` message with one `tool_result` block per `tool_use` block. A tool that failed still gets its result. The two appended messages look like this:

```json
[
  {
    "role": "assistant",
    "content": [
      { "type": "text", "text": "I'll check the current weather in San Francisco for you." },
      {
        "type": "tool_use",
        "id": "toolu_01A09q90qw90lq917835lq9",
        "name": "get_weather",
        "input": { "location": "San Francisco, CA", "unit": "celsius" }
      }
    ]
  },
  {
    "role": "user",
    "content": [
      {
        "type": "tool_result",
        "tool_use_id": "toolu_01A09q90qw90lq917835lq9",
        "content": "15 degrees"
      }
    ]
  }
]
```

Send it with the same `tools` as the first request.